**Q: If our bootstrap endpoint throws a 500, do Claude Desktop users lose their settings?**

That depends on whether the app already fetched successfully in the current session. Claude Desktop handles status codes from the bootstrap server, your endpoint that returns user configuration, as follows:

- `200`: the app parses the response and applies it.
- `304`: the app re-serves its cached response. It sends `If-None-Match` when it has one.
- Any `3xx` redirect, or another non-2xx status apart from `401` and `403`: the app counts a fetch error.

A `500` is a fetch error, so the app falls back to the last good response from this session if one exists. Without one, it stays in the degraded sign-in state. `401` and `403` are handled separately as authentication failures.